Sixteen Claude models can have growing conversations summarized automatically on one of the two Bedrock platforms: Haiku 5.5; Sonnet 4.6, 5, 5.5 and 5.6; Opus 4.6, 4.7, 4.8, 5, 5.5 and 5.6; Mythos 5.1 and 5.2; and Fable 5, 5.1 and 5.2. Claude Mythos 5 is not among them. Access is through the Messages API only, in beta. This is the threshold compaction lineup for Amazon Bedrock (bedrock-runtime).